**Q: I've edited `docker-compose.yml` to give our self-hosted Claude Managed Agents server more memory. I normally use `docker compose restart`. What's the procedure here?**

For a new memory limit on the `cma-server` service, recreate the container:

1. Wait for sessions to go idle and for their sandboxes to stop, so that you don't interrupt sessions or lose unsaved memories.
2. Use a terminal with no `ANTHROPIC_`, `CMA_`, `SSL_CERT_`, or proxy variables set.
3. Run this command with the same `COMPOSE_FILE` value or `-f` options that started the stack:

```bash
docker compose up -d --force-recreate cma-server
```

4. Check that `docker compose ps cma-server` shows `healthy`.

The `docker compose restart cma-server` command is the step for edits to the settings file, `compose.config.yaml`.